A new Docker Compose install of an already existing Claude Enterprise MCP tunnel passes verification only through its own `mcp-proxy` log. `mcp-proxy` is the proxy in each install's tunnel stack. Repeat the test, in which a member asks Claude to use a connector's tool, until this install's log contains `request completed` with status `200` or `202`. Check the log within 2 minutes of each call.